Making sense of the "exhaust" of collaboration, meaning the conversation people produce while working together, was beyond what humans could do and has become a job for agents, according to Anthropic's article "Turning conversation into knowledge: how Slack builds human-agent teams." Many research papers from Slack's early days found that conversation did not turn into knowledge and that people kept having to repeat themselves. The person who describes having those papers is Slack Chief Product Officer Jaime DeLanghe.